The Supermetrics connector for Claude works in a short sequence. A marketer asks a question, and Claude calls the relevant Supermetrics tools. The Supermetrics server returns normalized data, drawn from hundreds of marketing sources, along with a source, a timestamp and the transformation logic. Claude then reasons over those answers and recommends what the marketer should do next, according to Anthropic's case study on Supermetrics.